**Does Windsurf expect AI to shrink the number of software developers?**

No, it predicts the opposite. Anshul Ramachandran of Windsurf, the AI coding platform that uses Claude, said in Anthropic's case study: "AI won't reduce the number of developers. It will create more, working in partnership with AI to build bigger things faster." He argued that organizations given the ability to build more will take full advantage of it. Windsurf envisions AI amplifying developers rather than replacing them, and it believes that even if the developer's role evolves to work closely with AI, software development will expand rather than contract.